**When a token holds a character that HTTP headers can't carry**

A zero-width space, a curly quote, any other character above `U+00FF`, a NUL byte or a line break cannot travel in an HTTP header. If Claude Code finds one in a value it is about to place in a request header for the Claude API, whether directly or via an LLM gateway, nothing goes out. The message points to the variable or setting responsible, for example `ANTHROPIC_AUTH_TOKEN`. This failure is called an invalid request header value error.